**Pyright LSP: example prompts**

Pyright LSP integrates Microsoft's Python static type checker, Pyright, into Claude Code. After installing it, a user can draw on its type checking through plain-language requests to Claude. The plugin's Claude marketplace listing gives two example prompts: "check this file for type errors" and "what type issues are in my Python code". The first is directed at a single file, and the second asks about the user's Python code more generally.